**Q: Our office still gets faxes through RingEX. What does Claude's RingCentral plugin actually show me about them?**

Faxes are handled by the fax-inbox skill in the RingCentral plugin for Claude, which works in two steps. First it presents the fax inbox of the authenticated RingEX Phone user, meaning the person signed in, as a clickable list of recent faxes. Then, once you select a fax from that list, the skill reads back who sent it and the time.

It also reads back the fax's cover-page text, but only when that text is available. So for a selected fax, the details described in the plugin's Claude marketplace listing are the sender, the time and, where available, the cover-page text.